A data analyst at a furniture retailer has a script that asks Claude to audit supplier price sheets with many agents. The script breaks out of its loop at the first result, and the finished audit never reaches the file she saves.

The cause is how a Claude Code dynamic workflow maps onto turns. A dynamic workflow is an orchestration script that runs in the background. Launching it is one turn and its completion is another, so the `query()` stream in the Python Agent SDK yields a `ResultMessage` for each turn. The last one carries the final result. She should let the loop run to the end and overwrite the stored value each time:

```python
result = None
async for msg in query(prompt=prompt, options=options):
    if isinstance(msg, ResultMessage):
        result = msg.result
print(result)
```

This applies to Claude Code v2.1.154 or later, with a compatible CLI bundled in `claude-agent-sdk` 0.2.90 and later.